Tomás maintains two versions of a code-review agent, one in Python and one in TypeScript. He has written a function that prints a line when a helper agent finishes, but he is stuck on what filter pattern to supply and what the function should hand back.

The Claude Agent SDK lets him register that function as a `SubagentStop` hook with no matcher. A matcher is the optional pattern that narrows when a hook runs, so he can omit it. In Python:

```python
options = ClaudeAgentOptions(
    hooks={"SubagentStop": [HookMatcher(hooks=[subagent_tracker])]}
)
```

In TypeScript:

```typescript
const options = {
  hooks: {
    SubagentStop: [{ hooks: [subagentTracker] }]
  }
};
```

Here `subagent_tracker` and `subagentTracker` are his logging callbacks. Because they only log, each one ends by returning an empty object, `{}`.